The create-invite endpoint of the Admin API picks the seat for a Claude Enterprise invitee by itself. It has no seat parameter and no tier parameter. When the plan draws members from a finite pool of purchased seats, the seat comes automatically from the lowest tier that has availability. If every seat is taken, the request fails with a 400 error, and no additional seat is purchased.